**What should I put in a prompt when I ask Claude to repurpose a post for LinkedIn, Twitter and email?**

Claude Academy's example for Claude.ai covers four things: the piece to repurpose, the target formats, a request that everything match the brand while fitting each platform, and a pointer to reference material. A version of it:

```
Repurpose this blog post about AI-powered marketing analytics into:
- LinkedIn carousel
- Twitter thread
- Email nurture sequence (5 emails)
- Podcast talking points
- Infographic outline

Keep everything cohesive to my brand but fitting for the platform.
For our brand voice, review past work in my Google Drive's 'Social' folder.
```

The last line depends on having Google Drive connected so that Claude can read that folder.